More than 200 market indices from around the world, written "200+" in its Claude marketplace entry, are part of what one data plugin brings into Claude. The same plugin shows ETF profiles and how they are allocated across sectors, and it identifies the top gainers, the top losers and the most active tickers. Its name is the Alpha Vantage MCP Server.